**Worked example: three requests and the MailProbe plugin**

MailProbe, a plugin listed in the Claude marketplace, verifies email addresses in real time from the user's assistant, according to its listing. The plugin contains a skill called mailprobe, and that skill's description names the situations it is meant for. Three sample requests show how the description and the listing relate.

**Request 1: "Does this address exist?"** A user has a single address and doubts that it is real. The skill's description applies directly, since it says to use the skill when someone asks whether an email address exists.

**Request 2: "Can this address receive mail?"** This second question about a single address is also named in the description. It corresponds to deliverability, meaning whether mail can reach an address, which is the first of the checks that the listing mentions.

**Request 3: "Please clean this mailing list."** Here the user brings many addresses at once. A mailing list is one of three collections that the description mentions for cleaning, and the other two are a file of contacts and sign-up addresses. Besides deliverability, the listing says that MailProbe's verification covers disposable addresses (temporary, throwaway mailboxes), role addresses (those tied to a function or team instead of one person) and typo fixes.